A computational biologist has outgrown the fixed command-line steps for her single-cell project and wants to write her own Python pipeline without recoding every common stage. The scvi-tools skill in Anthropic's bio-research plugin, found in the GitHub repository anthropics/knowledge-work-plugins, covers this case. The skill gives guidance on deep learning analysis with scvi-tools, a framework for probabilistic models in single-cell genomics.

Alongside its command-line scripts, the skill ships `scripts/model_utils.py`, a file of importable functions meant for custom workflows. It provides seven of them: `prepare_adata()`, `train_scvi()`, `evaluate_integration()`, `get_marker_genes()`, `save_results()`, `auto_select_model()` and `quick_clustering()`. Together they cover data preparation, model suggestion, training, integration metrics, clustering, marker extraction and saving output. She can import the ones she needs into her own code and arrange them around the steps that are specific to her project.